# Questions and Answers: Rewinding a Long Debugging Session in Claude Code

*My debugging conversation has grown huge. Can I shrink it without losing the instructions I gave at the start?*

Yes. Run `/rewind` in Claude Code, pick a prompt around the middle of the session, and choose **Summarize from here**. The verbose part from that point forward is compressed into a summary, which frees context space, and your opening instructions remain as you wrote them. Summarizing leaves files on disk unchanged.

*I sent a correction while Claude was mid-task. Why does the menu show **No code restore** beside it?*

A checkpoint is a restore point for the files Claude edits, and one is created by each prompt that starts a turn. A message typed while Claude is still working can be marked **No code restore** because no checkpoint belongs to it.

*How do I undo the edits Claude made after that correction?*

Go to the prompt that began the turn and choose either **Restore code** or **Restore code and conversation**.

*Does that roll back only the edits after my correction?*

No. It reverts Claude's file edits for the whole turn. Suppose your first prompt led Claude to edit `parser.py`, you then interjected, and Claude went on to edit `lexer.py`. Restoring from the first prompt reverts the edits to both files.

*Which of the two restore options should I pick?*

Use **Restore code** to keep the conversation while the files go back. Use **Restore code and conversation** to return both to that prompt.